`markAsArchived` is a function in the Zoom plugin's Recording Download Pipeline example that tracks which Zoom recordings have been archived. Given a meeting UUID and an S3 path, it upserts a database record with four fields: `meeting_uuid`, `s3_path`, `archived_at` set to the current date, and `deleted_from_zoom` set to `false`.

```javascript
const db = require('./db');

async function markAsArchived(meetingUuid, s3Path) {
  await db.recordings.upsert({
    meeting_uuid: meetingUuid,
    s3_path: s3Path,
    archived_at: new Date(),
    deleted_from_zoom: false
  });
}
```